**Tool declaration built from live state**

Tool declaration is the step that fills the `tools` array of a Claude API request. When it reads live state, such as connected MCP servers, plugins, permissions or a feature flag, request 2 can carry a different set than request 1. On models with preserved thinking, including Opus 5.5 and later, the `signature` of each `thinking` block records the tool set and the API requires a match on replay, so the difference is a break. Descriptions and schemas rendered with anything dynamic are the same hazard. Array order alone is ignored, since tools are compared as a name-keyed set.